**Showing every Claude Code link as plain text**

Plain text in place of every hyperlink is available in Claude Code, and it extends to the two items that are links regardless of terminal detection: long sign-in URLs and the PR or merge request badge in the footer. The setting is the environment variable `FORCE_HYPERLINK` with any one of `0`, `false`, `no` or `off`. On releases older than v2.1.314, avoid the three word forms, since `false`, `no` and `off` switched hyperlinks on in those versions.